A mapping startup's tile-editing tools use a certificate from an in-house authority, and its agent server runs on Kubernetes. The developer's first idea is to rebuild the server image with the certificate baked in.

Self-hosted Claude Managed Agents reads a private certificate authority from a ConfigMap. She saves the authority's certificate as `ca.pem` and checks the server values file for `server.trustedCA.configMapName`. If it isn't set, she sets it to `cma-trusted-ca` and creates the ConfigMap:

```bash
kubectl -n cma-server create configmap cma-trusted-ca --from-file=ca.pem
```

If the value is already set, she adds the certificate to the `ca.pem` of the ConfigMap that it names. Either way, this step comes before allowing the Model Context Protocol (MCP) host that serves the tools and applying that change.